**Sending only new messages without writing the thread logic**

A long agent loop on the Claude API can avoid uploading its whole conversation on every turn by using a message thread (beta). Done by hand, this means setting a beta header, sending a create request first, then sending continue requests that hold only the messages since the last response, without `system` or `tools`. Anthropic's SDKs include a component that takes over all three jobs: the SDK thread helper. It creates the thread on turn one, continues it afterward, and puts `message-threads-2026-08-12` on every request that uses the thread, so your code doesn't add that header itself.